**Claude Haiku 5.5 and the Claude 4.7 tokenizer**

Claude Haiku 5.5 shares its tokenizer, the component that divides text into tokens, with Claude 4.7 and later models. This tokenizer is newer than the one behind Claude Haiku 4.5, and it yields more tokens for the same input: identical text counts as approximately 30 percent more tokens on Claude Haiku 5.5. The figure is an approximation, so a token count taken on Claude Haiku 4.5 gives only a rough estimate for the newer model.